# Plugins in Claude Desktop for Claude for Government

A plugin is a package that extends Claude with several capabilities in one step. In Claude Desktop for Claude for Government, those capabilities include skills, slash commands, sub-agents, and hooks, so one installation can deliver a whole set of them.

## Where plugins come from

Claude for Government has no public plugin marketplace. An organization's plugins are the ones that its administrators add.

## Where plugins work

Cowork and Code both support plugins. Chat has a version condition: skills that belong to the organization's plugins work in Chat when Claude Desktop is at version 1.44121.4 or later. Someone on an earlier version who wants to use a plugin's skill does so in Cowork or Code.

## Hooks and connectors

Two kinds of plugin content have their own rules in this deployment.

Hooks run at defined points during a session, and the place where they run is the user's own machine. Installing a plugin that contains hooks therefore means that part of the plugin executes locally.

Connectors arrive by two routes. Those that administrators provide are listed under **Plugins > Connectors**. Separately, a plugin is able to declare connectors of its own, but a declaration does not guarantee a connection. The settings that administrators choose decide whether a plugin's own connectors connect, so the presence of a connector in a plugin is not enough to conclude that it will be usable in a given organization.